Whether a summary is coherent, factually accurate and relevant is hard for traditional empirical scoring to capture. A developer checking summaries written by Claude should therefore expect an automated score of that kind to help while still falling short on these nuanced qualities. The Claude Cookbook guide "Summarization with Claude", published August 7, 2024, gives this warning about ROUGE scores, which it nonetheless treats as a useful method for evaluating summaries.